A market data coordinator is asked what outside feeds a research team needs before it charts a new report. For the initiating-coverage skill in Anthropic's anthropics/financial-services repository, Task 4 (Chart Generation) identifies two of the 25 required charts that rely on external data rather than on the research, model or valuation from Tasks 1 to 3.

chart_01 Stock Price Performance, covering 12-24 months, can use Yahoo Finance, Bloomberg or Alpha Vantage. chart_34 Historical Valuation Multiples needs historical P/E (price to earnings) and EV/EBITDA (enterprise value to EBITDA) from Yahoo Finance or Bloomberg; Alpha Vantage is listed only for chart_01.

Yahoo Finance or Bloomberg therefore covers both charts. The pre-start checklist marks historical valuation data for chart 34 as optional, but creating the full set of 25 requires external data access.